Sixty performer agreements land on a music festival's two lawyers each spring, every one drafted by a different agency in its own dense style. The festival's booking app displays a free-form paragraph about each deal, and lining up two paragraphs to spot differences in cancellation terms is nearly as slow as reading the originals.

Claude can generate structured summaries that follow a predetermined format, which is a layout fixed in advance. The developer writes one into the prompt: headings for parties, fee, performance date, cancellation and recording rights, always in that order.

Standardized summaries help legal professionals grasp the key points of varied documents quickly. They improve readability and make comparison between documents easier, especially when the originals are full of complex legal language or technical jargon. With matching headings, the lawyers can read the cancellation entry across all sixty agreements.